The breaking changes in Claude Sonnet 5.5, relative to its predecessor Claude Sonnet 5, number five on the Claude API:

1. Sending `thinking: {type: "disabled"}` produces a 400 error.
2. Forced `tool_choice`, which obliges the model to call a tool, also produces a 400.
3. Thinking blocks are tied to the model and the conversation that produced them.
4. On the Claude API and Google Cloud, computer use needs the `computer_toolset_20260801` toolset.
5. The advisor tool refuses Claude Opus 4.8, Claude Opus 4.7 and Claude Sonnet 5 as advisors.